**Q: `rewind_files()` in the Python Agent SDK wants a `user_message_id`. Where do I get that?**

Read it from the `uuid` field of a `UserMessage`. Version 0.1.17 of the Python Claude Agent SDK added `uuid` to the `UserMessage` response type to give direct access to the message identifiers that file checkpointing needs.

File checkpointing is the feature that reverts file changes made during a session back to a chosen checkpoint. It arrived in version 0.1.15 with the `enable_file_checkpointing` option in `ClaudeAgentOptions` and the `rewind_files(user_message_id)` method. The `uuid` field came two versions later, so on 0.1.15 or 0.1.16 you won't find it. Save the `uuid` of the message you may want to return to, then pass it to `rewind_files()`.